Adding up the figures from successive usage events would overcount in Claude Managed Agents (beta), since each event already holds the session's cumulative usage totals and tracked list cost. The most recent snapshot is the one to read. Sessions with a budget get that budget in the same event, and sessions without one do not. The event type is `session.usage`.